**Moving a script from a laptop to a CI pipeline**

While a developer writes and tests a Claude API script on their own machine, the recommended way to authenticate is to sign in with the `ant` command-line tool. The advice changes once that script starts running in continuous integration (CI), or gets deployed to a server that has an identity provider. Code in either of those places should not rely on the CLI sign-in meant for local work. The method to configure there is Workload Identity Federation.